A platform engineer, Noor, launches Claude Code through a wrapper script that restricts which settings get loaded. A colleague using the script tried two different commands to change how replies are written, and both were rejected:

```text
Output styles are saved to local settings (.claude/settings.local.json), which this session doesn't load, so the style can't be changed here.
```

The commands were `/output-style <style>` and `/config outputStyle=<style>`. Both save the style to `.claude/settings.local.json`. Noor's script passes a `--setting-sources` value that leaves out `local`, so the session never reads that file back. Claude Code refuses the switch instead of writing a setting that would have no effect.

The same refusal happens in an Agent SDK session whose `settingSources` leaves out `"local"`. Noor can add `local` to the setting sources, or set `outputStyle` in a settings file the session does load.